Before filing a ticket for new infrastructure, a site-reliability engineer at a concert-ticketing company wants to know whether an old staging cluster could host a seating-chart agent. The cluster is on Google Kubernetes Engine (GKE) and runs Kubernetes 1.29.

That cluster is too old for self-hosted Claude Managed Agents, whose minimum is Kubernetes 1.30. The version is one of four checks, and the cluster needs the other three items too:

- **The Agent Sandbox controller.** GKE supplies it as the Agent Sandbox add-on.
- **Nodes that run gVisor.** A GKE Sandbox node pool provides them.
- **A network plugin that enforces NetworkPolicy.** Dataplane V2 or Calico does this on GKE.

Her ticket therefore asks for version 1.30 or later with all three. On a cluster outside GKE the install steps are the same, but the cluster prerequisites differ.